**How to fetch more than a week of Claude API costs from the legacy cost report**

These steps apply to `GET /v1/organizations/cost_report`, the legacy Claude API endpoint that returns an organization's costs in daily time buckets.

1. Pick the start. `starting_at` is the one required query parameter. It takes an RFC 3339 timestamp, and the response includes buckets that start on or after that moment. Buckets are snapped to the start of the minute, hour or day in UTC.
2. Add `ending_at` if the range has an end. It is also an RFC 3339 timestamp, and only buckets that end before it are returned.
3. Set `limit`, the maximum number of buckets in one response. Without it a page holds at most 7 buckets. Values from 1 to 31 are accepted.

```bash
curl -G https://api.anthropic.com/v1/organizations/cost_report \
    -H 'anthropic-version: 2026-10-21' \
    -H "Authorization: Bearer $ANTHROPIC_API_KEY" \
    -d 'starting_at=2025-08-01T00:00:00Z' \
    -d 'limit=31'
```

4. Read `has_more` in the response. When it is true, more results remain, and `next_page` holds a cursor for them.
5. Send the next request with that cursor as the `page` query parameter.

```bash
curl -G https://api.anthropic.com/v1/organizations/cost_report \
    -H 'anthropic-version: 2026-10-21' \
    -H "Authorization: Bearer $ANTHROPIC_API_KEY" \
    -d 'starting_at=2025-08-01T00:00:00Z' \
    -d 'limit=31' \
    --data-urlencode "page=$NEXT_PAGE"
```

Here `$NEXT_PAGE` is a shell variable holding the `next_page` value from the previous response. The cursor is opaque, so pass it back as received without parsing it or building one yourself.

6. Stop when `has_more` is false. At that point `next_page` is `null` and there is nothing further to request.